**I'm new to prompting. Does Anthropic have a before-and-after example of a prompt being improved?**

One appears on Anthropic's coding solutions page (claude.com/solutions/coding). The starting point is a short prompt for sorting customer support tickets:

```
Classify all customer support tickets into the most relevant category. Here is the list of categories to choose from: {{CATEGORY_LIST}} Here is the content of the support ticket: {{TICKET_CONTENT}}
```

The names in double braces are template variables, placeholders for the category list and the ticket text. Asked "What would you like to improve?", the user replies, "Please include a rationale for the classification." The short prompt is then rewritten into a longer, structured one that keeps both variables and asks for reasoning along with the chosen category.